The developer of a greenhouse climate-report app tops up her company's Claude credit, hoping to clear refusals on requests charged to one grower. Nothing changes.

With Linked billing, a beta feature of Claude Platform OAuth, the money has to come from the organization that is billed. When her app bills the grower, that is the grower's organization. If some other company's app billed her, it would be her own. Credit bought in the Claude Console for the billed organization can pay, and an organization with invoiced billing is invoiced for these requests. Some promotional credits from Anthropic can't pay for them, so a grower holding only those may still be refused. Her top-up helps only with requests that she pays for. She can resend a refused request that way, with `bill_to` set to `self`.